**Read-only Postgres access from a TypeScript Agent SDK script**

To let a TypeScript Claude Agent SDK agent run SQL without being able to write, launch the DBHub MCP (Model Context Protocol) server against a config file. The file, `dbhub.toml`, holds `readonly = true` for the `execute_sql` tool, and no connection string is passed on the command line. Options for `query()` look like this:

```typescript
const options = {
  mcpServers: {
    postgres: {
      command: "npx",
      args: ["-y", "@bytebase/dbhub", "--config", "dbhub.toml"]
    }
  },
  allowedTools: ["mcp__postgres__execute_sql"]
};
```

The permission entry `mcp__postgres__execute_sql` combines the server key `postgres` with DBHub's tool name.